**My proxy log shows just one "route configured" line. With three services running, shouldn't there be three?**

One is the expected count. The MCP tunnels quickstart for Claude Platform (research preview) runs three containers, but the proxy config defines a single route, `echo: http://hello-mcp:9000`, which sends traffic to the sample MCP server. The check is:

```bash
docker compose logs mcp-proxy | grep "route configured"
```

PowerShell users replace `grep` with `Select-String`. You should get one line, and it should be for `echo`. Zero lines is a different matter, though not necessarily a problem: the containers need a few seconds to start, so repeat the command if the first attempt returns nothing.